A systems programmer joins a group that serves machine learning models. She knows what she wants to verify in one component, but it's written in a language she has barely used. Many function names also assume ML knowledge that she lacks.

Members of Anthropic's Inference team met both obstacles, as described in the July 24, 2025 article "How Anthropic teams use Claude Code". When they needed to test functionality in unfamiliar languages like Rust, they explained what they wanted to test, and Claude wrote the logic in the native language of the codebase.

Team members without ML backgrounds also depended on Claude to explain model-specific functions. Work that normally required an hour of Google searching took 10-20 minutes, which Anthropic described as an 80% reduction in research time.